**A retry that needs repeating, not repairing**

One failure in Claude Platform's fallback credit beta calls for no change to the body, the betas or the token. The platform is momentarily unable to check the credit token, which is the value from a refusal that a retry on another model presents. An identical request with an identical token is the right response, and it has to go out within the token's 5 minutes. Developers calling through the SDK get that repeat automatically. The failure arrives as a 529 `overloaded_error`, unlike the 400 `invalid_request_error` used for the remaining token errors, and its text is `fallback_credit_token: redemption temporarily unavailable`.